# Worked example: three contact tasks with the RocketReach plugin

A sales representative has the RocketReach plugin for Claude Code and Cowork. The plugin includes five components, named `build-list`, `enrich-company`, `enrich-person`, `prospect` and `verify-email`. The representative's three tasks call on the last three.

**Task 1: find decision-makers from a description.** The representative has an ideal customer in mind but no names. This fits `prospect`, which accepts the description in plain English. The answer is a ranked table of decision-makers, and it comes with verified contact data.

**Task 2: reach someone a colleague mentioned.** The colleague passed along only a person's name and where that person works. Name plus employer is one of the lookups that `enrich-person` supports. Had the representative held a different detail, the component also searches by name, email, phone, LinkedIn URL or NPI number. It returns the person's profile together with verified contact info in the form of emails and phones.

**Task 3: test an address from old notes.** The representative already has this email address and wants to know whether it is deliverable, which is the purpose of `verify-email`. The component performs three checks:

1. It confirms the format of the address.
2. It checks that the domain accepts mail.
3. It probes the mailbox on the receiving mail server.

Valid, invalid and catchall are among the results it can report.